**Q: I upgraded Bash through Homebrew on the Mac that runs my `ant` worker. Will the agent's commands in a Managed Agents self-hosted sandbox use the new version?**

They won't. On macOS, the worker's bash tool runs the system Bash 3.2 found at `/bin/bash`, regardless of any newer Bash that Homebrew installed. A Mac also needs host preparation before you use memory stores on it.

For Claude Managed Agents self-hosted sandboxes (beta), the `ant` worker's host requirements are short. The machine must run Linux or macOS, and Bash must exist at exactly `/bin/bash`, which matters if you are trimming a Linux image. On the network side, the worker that polls the environment's queue and executes tool calls needs only outbound HTTPS.